Step 2 of the clinical-trial-protocol Claude Code skill in Anthropic's anthropics/healthcare repository tells Claude to read the selected protocol template file in its entirety before drafting. Claude is asked to internalize several things: the NIH template structure for Sections 1-6, the content depth targets from shared guidance, the terminology specific to the intervention (device versus drug), and the table formatting guidelines. It is also given two quality principles, stated as "comprehensive over brief, specific over generic."